To have a Framer website built or changed from a chat with Claude, a user supplies three things: a connection to their Framer account, a project link, and a description of what they want built or altered. This is the way of working set out for the Framer plugin, which is listed in the Claude marketplace.